Reading its environment, processing environment work, reading and updating sessions, reading skills, and authenticating with an API key are the permissions bundled for a self-hosted sandbox worker on Claude Platform on AWS. In IAM terms they are `GetEnvironment`, `ProcessEnvironmentWork`, `GetSession`, `UpdateSession`, `GetSkill` and `CallWithBearerToken`. The narrowest managed policy that suffices for the worker holds exactly those six. Attach it, `AnthropicSelfHostedEnvironmentAccess`, to the principal the worker authenticates as.